**`req.with(headers: ...)` in a Ruby key middleware**

`req.with(headers: ...)` gives the next handler a request with different headers, which lets a middleware in the Anthropic Ruby SDK swap `authorization` for `x-api-key` under Claude API version `2026-10-21`:

```ruby
send_x_api_key = lambda do |req, nxt|
  next nxt.call(req) unless req.headers["authorization"] == "Bearer #{api_key}"
  nxt.call(req.with(headers: {**req.headers.except("authorization"), "x-api-key" => api_key}))
end

client = Anthropic::Client.new(api_key: api_key, middleware: send_x_api_key)
```

The line above it passes through any request that lacks the key, such as one redirected to another origin. `Anthropic::AWSClient` has no `middleware:` argument, so pass `request_options: {middleware: send_x_api_key}` with each request there.